**In a multiagent Managed Agents session, can I rely on `stop_reason: budget_reached` as my only test for "the cap was hit"?**

Mostly, with one exception. When the whole session pauses at its budget cap, a `session.status_idled` webhook fires, and the `session.status_idle` event on the session's stream carries `stop_reason: budget_reached`.

The exception is a pending tool ask. If another thread is waiting on one, that wait outranks the cap at the session level, so the session-level idle event will not give you `budget_reached`. Picture a research subagent stopped by the cap while a second subagent waits on a tool ask: the second one takes precedence. The child-thread webhook `session.thread_idled` covers the paused subagent, and `session.budget_reached` is the dedicated webhook for a session that reached its budget and paused.